**Why does my agent's request to Claude keep growing during long tasks?**

*My agent works fine on quick jobs, but on long investigations each request is bigger than the one before. Is that expected?*

Yes, that is how tool use works. An AI agent sends Claude a new request every time Claude uses a tool, and that request carries all the earlier tool calls along with their results. A long job, such as working out why more payments are failing in an online store, takes many tool calls, so the requests keep getting larger. Your agent can finish only if each request stays smaller than Claude's context window. Tool search, context editing (in beta) and programmatic tool calling are three features that reduce request size.